**Q: Which Microsoft 365 tools in Claude are the "11 limited" ones? I assume starting a Teams chat counts.**

Starting a new Teams chat isn't one of them, and it can be set to Always allow. The limit on Claude's Microsoft 365 connector, which stops users from choosing Always allow, covers these write tools:

- **Outlook (four):** send an email, forward an email, send a draft, set automatic replies
- **Calendar (four):** create, change, delete, or respond to an event
- **Teams (three):** send a chat message, post in a channel, reply in a channel

The limit applies to Team and Enterprise organizations that added the connector before November 9, 2026. Anthropic will remove it on or after December 9, 2026, a change that organizations with HIPAA enabled aren't part of.